Rosa runs infrastructure for a logistics company. Claude Tag is already set up in one of the company's Slack channels, and she wants that channel under Terraform without losing what was configured.

The Anthropic Terraform provider, which is in public beta, models such a channel as the `anthropic_beta_claude_tag_slack_channel` resource, and that resource supports the `terraform import` command:

```shell
terraform import anthropic_beta_claude_tag_slack_channel.example_beta_claude_tag_slack_channel '<id>'
```

Here `example_beta_claude_tag_slack_channel` is the example resource name, and `<id>` is a placeholder to replace.

Importing first matters because the resource takes over a channel that is already set up. Its first apply clears any stored `enabled`, `instructions`, `model`, `environment_id` and `guest_policy` that `settings` leaves out, the plan does not list them, and the old values cannot be restored. Rosa imports the channel, runs a plan to see what is stored, and adds each setting she wants to keep to `settings`.